Tool-loop reminders are what turn-scoped system messages are mostly used for in the Claude Messages API. These are `role: "system"` messages with `clear_at: "next_user_message"`, in beta under the header `mid-conversation-system-clear-at-2026-08-21`. The procedure has two parts. Whenever the model should see the reminder, append it after the `user` message that holds the `tool_result` blocks. Then leave every earlier copy untouched, because only copies after the last user message reach the model. Claude Sonnet 5.5 might ignore a reminder that follows every tool result, so send reminders less often on that model.